**What to install for query routing with Claude and LlamaIndex**

Reproducing the Claude Cookbook's Python example of routing queries across indices, published March 1, 2024, takes a framework, a connection to Claude and a source of embeddings. The framework comes from `llama-index`. Access to Claude as the LLM comes from the Anthropic integration, `llama-index-llms-anthropic`. Embeddings come from the HuggingFace integration, `llama-index-embeddings-huggingface`. All three are added with pip from notebook cells before the `RouterQueryEngine` is built:

```
%pip install llama-index
%pip install llama-index-llms-anthropic
%pip install llama-index-embeddings-huggingface
```